Having a place to keep memories between sessions has not settled much for one data analyst. He wonders what good habits look like: when to check what is already known, when to save something, and how to phrase a note so it turns up later.

The Kemory Plugin bundles a skill for this, named `kemory`, which explains how to use Kemory persistent memory well. It names four practices. The first is to recall before re-deriving, so that something already stored is looked up before it is worked out again. The second is to rate the memories that get used. The third is to store durable facts as they happen. The last is to write memories so that semantic search, meaning search by meaning, can find them again.